Step 2 of the quote-build skill in Claude for Manufacturing has Claude look for comparables, meaning prior jobs that inform the new price. It searches earlier jobs for the same part number first, then similar parts by material, process and size. For each one, Claude shows what made it comparable and how the new job differs, for instance half the quantity, a different finish, or eighteen months of material inflation. If nothing comparable exists, Claude says so clearly and does not produce a confident number off nothing.